**A request that succeeds while an OpenAI field does nothing**

A successful response from the Claude API through an official OpenAI SDK doesn't prove that every field in the request took effect. Anthropic's OpenAI SDK compatibility layer passes over most unsupported fields silently, while certain others, like `response_format` set to `text`, cause a 400 error. A developer who changes the reasoning effort setting and sees no error has met one of the silent cases, because the layer disregards `reasoning_effort`.